To build a handover document, a theater ticketing company's developer tries to export the reasons colleagues wrote when signing off Claude Enterprise security controls. The notes are visible on the Security posture page, yet the export column is blank throughout.

The Compliance API's Security posture endpoint does not return these comments. Each attestation's `comment` is `null`, even when the page shows one, and the top-level `comments_status` takes one of two values:

- `not_enabled`: the endpoint does not return comments for the organization.
- `not_permitted`: the key holds neither `read:compliance_user_data` nor `read:org_audit`, which also makes every `attested_by` (the person who attested) `null`.

Adding a scope therefore does not bring the text back. The export should print "see Security posture page" rather than "no reason given", because `not_enabled` with a `null` comment does not mean the attestation lacks one.